Moderators of a classifieds site used to get Claude's verdict on each ad as a sentence, which a pile of regular expressions then picked apart. The developer switched to schema-shaped JSON, left the prompt untouched, and noticed that each request now counts slightly more input tokens.

That increase is expected with structured outputs in the Claude API. When a request sets `output_config.format`, Claude automatically receives an additional system prompt that explains the output format. The developer doesn't write that prompt, but it raises the input token count slightly and costs tokens like any other system prompt.

For the site's budget, the practical step is to base the per-ad estimate on requests that include the output format. Figures taken from the older free-text version will come out a little low.